**Case study: one product, three stages of Claude integration**

Consider a fictional meeting-notes product and the point at which each of its needs did or did not call for Claude Platform OAuth, the service that lets people approve a product's requests with their Claude account.

**Stage one: summaries.** The founders' server sent transcripts to Claude using the credentials of their own Claude organization. No user approved anything, so no OAuth app was needed. An OAuth app is a product's registration with Anthropic, and calling Claude for one's own product with one's own credentials does not involve it.

**Stage two: easier registration.** Visitors were abandoning the sign-up form at the password field, and many of them already used Claude. Signing in with Claude fits this need, because it lets users create an account in the product and log in later with their Claude account.

**Stage three: customer-paid usage.** A large customer wanted the Claude usage from its meetings charged to its own Claude organization. That is the purpose of Linked billing. The founders had one condition to confirm on the customer's side, which was that the organization pays Anthropic directly.

| Need | Feature | OAuth app? |
|---|---|---|
| Call Claude with the developer's own credentials | None from Claude Platform OAuth | No |
| Sign-up and login without a new password | Signing in with Claude | Yes |
| Customer's organization pays for usage | Linked billing | Yes |

Stages two and three carry a caveat that the founders had to weigh. Claude Platform OAuth is a Beta Service whose endpoints, parameters, and behavior can change during the beta, and it might not be suitable for production use.